**Q: Claude Code quit on me halfway through a long task and left this in my terminal: "Claude Code exited after an unrecoverable interface error". How do I get my conversation back?**

Start Claude Code again from the same directory and resume:

```bash
claude --resume
```

That picks the conversation back up. The full message has this form, with the specific error in the parentheses:

```text
Claude Code exited after an unrecoverable interface error (<error>).
```

Claude Code prints it when its terminal interface hits an error it can't recover from and the program exits. This can happen in either renderer, classic or fullscreen, so seeing the message doesn't mean you were in fullscreen. Fullscreen is named only in an extra sentence, which appears when the error happened while that renderer was starting.